**Q: Is `session.status_idle` how Claude Managed Agents says "finished"? I'm porting a worker from a job queue where idle always meant the job was over.**

Not by itself. In Claude Managed Agents, where each run of the hosted agent is a session, an idle event comes with a `stop_reason`, and that value decides what your runtime code does next:

- `requires_action`: stay in the loop and keep reading events.
- Any other value: break out of the loop.

Your queue habit would therefore drop the stream too early whenever `requires_action` shows up. Leaving the loop doesn't always mean the session is over, either. `budget_reached` is one of the values that you exit on, yet it is not terminal, and changing or removing the budget resumes that session.